"It was mentioned somewhere last week" is the kind of citation that leaves an executive assistant hunting through four apps. She needs enough detail to open the original.

The attribution rules of the knowledge-synthesis skill, in Anthropic's enterprise-search plugin, say what a citation contains. Claude always names the source type, such as ~~chat, ~~email or ~~cloud storage (placeholders for connected tools). It includes the specific location (channel, folder or thread) and the date or relative time. It adds the author when relevant, and document or thread titles when available.

Three source types have their own rule. For ~~chat Claude notes the channel name, for ~~email the subject line and sender, and for ~~cloud storage the document title. An email citation in the skill's example reads:

```
- ~~email: "API Decision" from Sarah Chen (Jan 15) — formal confirmation
```